At most one phase per turn, and nothing activated until Phase 4 has been signed off: these two rules constrain Claude while it sets up Anthropic's oncall-kit for a team. They apply across five gated phases, where a gate is a point at which Claude stops for the human. The instructions come from the kit's `oncall-setup` skill, which is intended for use right after the oncall-kit plugin is installed or when someone asks to "onboard this channel", "set up on-call" or "bootstrap the on-call kit".